**Why doesn't `--system @prompt.txt` load my file?**

*I ran `ant beta:agents create` with `--system @./prompts/researcher.txt`, and the agent's prompt is now the path itself. Isn't `@` supposed to inline files in Anthropic's CLI?*

It does so in stdin bodies and structured flag values, but on plain scalar flags it isn't reliable. Some of them send the value as written, including `--system` on `beta:agents` and `--content` on `beta:memory-stores:memories`.

To load a file into one of those fields, set the field in a stdin body. `ant` merges the body with your flags, so the rest can stay on the command line:

```sh
ant beta:agents create --name "Researcher" --model '{id: claude-sonnet-5-6}' <<'YAML'
system: "@./prompts/researcher.txt"
YAML
```